**Planning a pilot that measures Claude Fable 5 fairly**

A pilot made up of short, easy prompts will show that Claude Fable 5 handles straightforward tasks reliably, and it will undersell the model's range. The model's particular strength is end-to-end work that takes a person hours, days, or weeks, including problems that were too complex, long-running, or ambiguous for prior models. The teams with the best outcomes give it their hardest unsolved problems, so the test set should start there.

1. **Include a hard, well-specified build.** First-shot correctness, meaning a correct result on the first attempt, is better on Claude Fable 5 than on Claude Opus 4.8 for complex problems with a clear specification. Early testers reported implementing in a single pass systems that had previously needed days of iteration.
2. **Include a tangled request.** Hand over a complex, multithreaded request and ask the model to determine the next steps. Navigating ambiguity is another area where Claude Fable 5 improves on Claude Opus 4.8.
3. **Include difficult images.** Dense technical images, web applications, and detailed screenshots are read with substantially higher accuracy than on Claude Opus 4.8, often with fewer output tokens. Because Claude Fable 5 is trained to use bash and crop tools on flipped, blurry, or noisy images, give it those tools when the test images are degraded.
4. **Allow enough time.** Effort is the setting that trades intelligence against latency and cost. At higher effort settings, one request on a hard task can run for many minutes, especially when the model must gather context, build, and verify its own work. Autonomous runs can extend for hours. Longer turns are among the largest shifts that teams meet with Claude Fable 5, so a pilot that cuts requests off early may stop the model before it finishes.